**I keep mixing up where the store ID goes in these Python calls. Is it always the first argument?**

Not always. In the Python SDK for Claude Managed Agents memory stores (public beta), `memory_versions.list` takes the store ID as its first positional argument. The calls that act on a single item, namely `memory_versions.retrieve`, `memory_versions.redact` and `memories.delete`, take that item's ID first and receive the store through the `memory_store_id=` keyword:

```python
# store ID first
client.beta.memory_stores.memory_versions.list(store.id, memory_id=mem.id)

# version or memory ID first, store as keyword
client.beta.memory_stores.memory_versions.retrieve(version_id, memory_store_id=store.id)
client.beta.memory_stores.memory_versions.redact(version_id, memory_store_id=store.id)
client.beta.memory_stores.memories.delete(mem.id, memory_store_id=store.id)
```

Store IDs begin with `memstore_`, memory IDs with `mem_` and version IDs with `memver_`, so the prefix tells you which ID you're holding.